Reviewing a draft goes better when you know which parts to check first. In Claude Cowork, including the words "flag anything you're not confident about" in the prompt gives you that starting point. Getting a draft that is organized and worded the way your team writes takes a different step: place an example you like, perhaps an earlier retro, in the working folder so that Claude matches its structure and voice.